**Review: proposed workspace settings for the Claude Code VS Code extension**

A teammate proposes these values at workspace level, for a project that people open on ordinary internet-connected laptops with current extension versions:

```text
claudeCode.initialPermissionMode            bypassPermissions
claudeCode.allowDangerouslySkipPermissions  true
claudeCode.archiveInactiveSessions          30
claudeCode.autosave                         true
```

**`initialPermissionMode`: wrong place.** This setting picks the permission mode in which new conversations start. Since extension v2.1.225, VS Code ignores workspace values for it and reads user settings. Each person has to set it there, and anyone working in a WSL, SSH, or dev container window has to use VS Code's remote settings.

**`allowDangerouslySkipPermissions`: remove it.** The proposal correctly pairs it with `bypassPermissions`, which needs it on. The environment is the problem. The setting, `false` by default, puts Bypass permissions in the mode selector and belongs only in sandboxes without internet access. These laptops don't qualify. The other starting modes are `plan`, `acceptEdits`, and `default`; `default` and its alias `manual` both give **Manual** mode.

**`archiveInactiveSessions`: unsupported number.** The value is the number of days without activity after which a session is archived automatically. The choices are `1`, `2`, `7`, and `14`, plus `0` to disable archiving, so `30` is not among them. If the aim is to keep idle sessions for more than two weeks, `0` is the option that fits. The default is `14`, and the setting needs v2.1.265 or later.

**`autosave`: harmless but redundant.** It already defaults to `true`, saving files before Claude's Read, Edit, and Write tools run.